# Troubleshooting: `app.downloadFile` rejects in an MCP App

**Applies to:** MCP Apps that render in Claude and save files with `app.downloadFile` from `@modelcontextprotocol/ext-apps` 1.1.2 or later.

**Symptom:** The promise from `app.downloadFile` rejects, and the view (one rendered instance of the app's UI) receives no result.

**Background:** Four failures arrive as a result with `isError: true`: Claude refused the request, the user canceled, Claude closed the **Download file** dialog, or Claude couldn't start the download. Failures outside those cases reject the promise instead. Catch the error, then read its message and its `code`.

**The message includes `Invalid params for ui/download-file`.** Your app sent a malformed request. One cause is a `blob` that isn't standard base64. Another is an item with no `uri`. Encode binary data as standard base64 without a `data:` prefix, and give every item a `uri` such as `file:///report.csv`.

**The message includes `Request timed out`.** The MCP Apps SDK gave up waiting for a result, which happens after 60 seconds by default. The limit belongs to the SDK. Claude places no time limit on the **Download file** dialog.

**The code is `-32601` and the message is `Method not found`.** Claude doesn't offer downloads in the place where this view appears. Test for the capability before sending, after `app.connect()` resolves, as in this TypeScript for a view whose HTML has `<button id="export">`:

```ts
await app.connect();
if (!app.getHostCapabilities()?.downloadFile) {
  document.querySelector("#export")?.remove();
}
```

Run the check each time a view starts. Where `downloadFile` isn't set, offer the content another way, such as text that the user can copy.